A data engineer, Olu, asked Claude to update a pipeline and run its test suite. The tests take a long time, and Claude sits idle waiting for them even though other files still need editing. He considers canceling the run and starting the tests himself in a separate terminal.

The Claude Code VS Code extension offers a better route. When a command or a subagent (a helper agent working on part of the task) keeps Claude waiting, Olu can look below its entry in the chat panel and click **Run in background**. Claude then continues its turn, and it is notified when the work finishes, so Olu doesn't have to report back that the tests are done.

The **Run in background** action doesn't appear in every case, so he may not always see it under an entry.